**Leftover sampling settings that break a Claude trial**

Every request from a subtitle-translation tool passes `temperature=0.7` and `top_p=0.9`, defaults that a shared wrapper has added for years. Pointed at `claude-opus-4-7` through the OpenAI Python SDK, each call returns a 400 error.

In the OpenAI SDK compatibility layer for the Claude API, Claude 4.7 and later models and Claude Mythos Preview reject a `temperature` below 1. They also reject any `top_p` other than `0.99`. Either value in this wrapper is enough to cause the error.

The fix is to omit both fields. With `client` as the OpenAI client pointed at `https://api.anthropic.com/v1/`:

```python
response = client.chat.completions.create(
    model="claude-opus-4-7",
    messages=[{"role": "user", "content": "Translate into Spanish: See you tomorrow."}],
)
```

The wrapper should stop injecting either parameter for these models.